A literature-survey app emails its report the first time the agent goes quiet, and some emails leave before the survey is complete. The app runs on Claude Managed Agents (beta) with dynamic workflows, where the agent starts runs for work with many pieces. A `session.status_idle` event alone does not prove completion, because a paused run doesn't keep the session `running`. The work is done only when the set of open run IDs is empty and `event.stop_reason.type` is `"end_turn"`. The set gains an ID on `workflow_run.created` and loses it on `workflow_run.status_ended`. The check goes in the idle branch of the event loop, in Python:

```python
if not open_runs and event.stop_reason.type == "end_turn":
    break
```

In TypeScript, with the loop labeled `loop`:

```typescript
if (openRuns.size === 0 && event.stop_reason.type === "end_turn") break loop;
```

An idle caused by the client's own request, such as an interrupt, doesn't count.